A billing export is a wall of numbers, and comparing it with a single prior month yields noise. When prompting Claude Cowork to find cloud cost anomalies, address both problems: ask for a comparison against the trailing three-month average, and ask it to flag only lines beyond a cutoff like "more than 20% over." The first instruction sets the comparison baseline, and the second sets the threshold.